**`tie` and `both_bad` as judge verdicts**

`tie` and `both_bad` are the verdicts a pairwise judge can return instead of naming a winner. A pairwise judge is a model that reads an input and two candidate outputs from a Claude app eval, labelled A and B, and decides which is better. Allowing these two answers is a default, so the judge is never forced to choose. A companion default concerns the labels: which candidate is A and which is B should be randomized on every case.